Surveyors at a construction firm share site photos in Claude chats, and the firm's administrator, Dele, wants to retrieve one from January 2027 with the location stored inside the picture still intact.

The Claude Compliance API's "Download file content" endpoint, `GET /v1/compliance/apps/chats/files/{claude_file_id}/content`, fits this goal because of the photo's date. An image file created on or after December 15, 2026 (UTC) downloads as the original file, in its own format, together with any embedded metadata such as location or Content Credentials. Dele passes the photo's file ID as `claude_file_id`, and whatever metadata the original carried comes with it.

One exception applies. When the original is unavailable, the image usually downloads as a JPEG copy instead. That copy may be resized and has no such metadata.